Prompts fetched from a Model Context Protocol (MCP) server come back in MCP types, while `anthropic.beta.messages.create()` takes Claude API types. The Anthropic TypeScript SDK bridges the two with a beta converter, `mcpMessages`, exported from `@anthropic-ai/sdk/helpers/beta/mcp`. If the prompt contains something that the Claude API can't take, such as a resource link or content in an unsupported MIME type, the conversion throws `UnsupportedMCPValueError`. Here `mcpClient` is a connected MCP client:

```typescript
const { messages } = await mcpClient.getPrompt({ name: "my-prompt" });
await anthropic.beta.messages.create({
  model: "claude-opus-5-6",
  max_tokens: 1024,
  messages: mcpMessages(messages)
});
```